# Routing Inference hooks frames through one endpoint (Python)

An AI security server for Inference hooks, which only Claude Enterprise organizations can use, needs a single URL. Tool call frames and file frames reach the same endpoint as prompt frames, with the same headers and signature, so verify the signature first and then branch on `type`.

```python
def route(frame):
    kind = frame.get("type")
    if kind == "tool_call":
        latest = frame["messages"][-1]
        calls = [b for b in latest["content"] if b["type"] == "tool_use"]
        return judge_calls(calls)        # one verdict for all calls
    if kind == "file":
        return judge_upload(frame["file"])  # one verdict for this upload
    return judge_other(frame)
```

The three `judge_` functions are your own policy code.

1. **Handle `"tool_call"`.** Anthropic sends this frame when Claude produces tool calls. It shares the prompt frame's top-level fields, but `messages` has only the newest `assistant` message, and each `tool_use` block adds `tool_info`. Index `-1` matters because the protocol may later insert earlier messages in front. Pass the calls as a group: the verdict covers the entire frame, with no way to approve only part of it.
2. **Handle `"file"`.** This frame arrives when a member uploads a file covered by a file check, before the file is stored or reaches Claude. It has a `file` object and lacks both `messages` and `model`, so code that reads those keys unconditionally will fail here.
3. **Keep `session_id` out of file rules.** On a file frame it is whatever conversation identifier the app sent, or `null` without a session. It proves neither that the conversation exists nor that the member owns it.
4. **Test the file branch separately.** File checks are in beta, file frames go only to organizations with **Check files** on, and **Test connection** never sends one.